**Q: Will PaidSync's GA4 plugin actually fix setup problems, or only list them?**

It can fix them. Google Analytics Skills by PaidSync.ai, a Claude marketplace plugin, includes `ga4-tracking-fix`, a skill that fixes Google Analytics 4 (GA4) setup problems found in an audit. It works one approved change at a time. The fixes include marking or unmarking key events, registering custom dimensions, linking Google Ads, setting data retention and adjusting enhanced measurement. The plugin's `ga4-property-audit` skill is the one that audits a property end to end, and the listing states that the skills ask for your approval before any change.